**Q: `last_error` is non-null on my Anthropic telemetry destination, so deliveries must still be failing. Right?**

Not necessarily. On a destination listed by the Anthropic Terraform provider's `anthropic_beta_telemetry_destinations` data source, a later successful delivery doesn't clear `last_error` or `last_error_at`. These two attributes under `delivery_health.traces` record the message and time of the most recent failed delivery, and they always change together.

To see whether things recovered, compare timestamps. `last_success_at` is the time of the most recent successful delivery. If it is later than `last_error_at`, a delivery has succeeded since the failure that `last_error` describes.